`new GuzzleHttp\Client(['stream' => true])` creates the streaming Guzzle client that Anthropic's PHP SDK needs for reading a Claude Managed Agents session event stream (beta namespace). It is passed per call, as the `transporter` entry of `requestOptions` on `streamStream()`. Without it, PHP's default buffered PSR-18 HTTP client never returns, since the session stream is open-ended. Only `streamStream()` calls use this transporter; `events->send()` and other calls keep the default client.

```php
$streamingClient = new GuzzleHttp\Client(['stream' => true]);

$stream = $client->beta->sessions->events->streamStream(
    $session->id,
    requestOptions: ['transporter' => $streamingClient],
);
```